**SAML to Claude is working. How do I get Google Workspace to provision users automatically on our Enterprise plan?**

Turn on SCIM auto-provisioning, which Claude offers on Enterprise plans and eligible Console organizations. In the Claude app's settings in the Google Admin console:

1. Go to the Autoprovisioning section and click "Configure autoprovisioning." You may need to enable this in Google Workspace admin settings first.
2. Enter the Endpoint URL and Access token from the WorkOS setup flow in your Claude organization's settings.
3. Map the `primaryEmail` attribute to the Claude email field.
4. Enable provisioning and save.

SAML must use `primaryEmail` as well. Once the app is assigned to users, check that provisioned people appear in your Claude organization's member list.